**Was anything saved when the workspace update failed?**

Check the error's `message` for a list of saved changes; if it has none and the failure carries one of the documented attach codes, the request changed nothing. That rule covers Admin API requests that attach your own bucket to a workspace for Enterprise Frontier Safeguards, a beta feature. To learn why the request failed, look for a value such as `transcripts_storage_required` or `storage_profile_mismatch` in `error.details.error_code`.